# Four mistaken assumptions about Plugins API results

Scripts written against the Plugins API tend to read too much into a status code or a short list. The API serves Claude Enterprise organizations only (not Claude Console organizations, nor those with HIPAA readiness enabled) and needs an Enterprise Admin API key.

**"A server error means that my upload left nothing behind."**
A `5xx` from `POST /v1/organizations/plugins` proves no such thing. For any `5xx` apart from `503` `registration_pending`, the plugin might have been created, and the next step is to find out whether the upload was stored. The SDK can also send a failed upload again by itself, so one call in your code may have meant more than one attempt.

**"Every 503 should be retried."**
The `503` that carries `registration_pending` must not be. It reports that the plugin was created while its registration did not complete. Take the ID in `details.plugin_id` and upload the same files as a version of that plugin.

**"A wrong ID in a list filter will raise an error."**
On `GET /v1/organizations/plugins`, a `marketplace_id` or `owner_user_id` that matches nothing in your organization produces an empty page. Filters, including `owner_type` (`organization` or `user`) and the date filters, combine with AND, so a single unmatched value empties the result. A member's departure is not such a case: their `user_`-prefixed ID continues to find their plugins.

**"`created_at[gt]` shows me everything added since my last run."**
The list accepts `created_at[gte]`, `created_at[gt]`, `created_at[lte]` and `created_at[lt]` as RFC 3339 timestamps. A plugin might nonetheless join the list with a `created_at` earlier than your previous listing. To detect additions, fetch the full list and compare its `id` values with the earlier list's.